`max_tokens=1024` is the limit that Anthropic's Python example for the Claude Message Batches API gives Claude Haiku 5.5 (`claude-haiku-5-5`) on a task whose answer is a single word. The value leaves room for thinking. Claude Haiku 5.5 thinks by default, and that thinking is counted toward `max_tokens`, so the limit must hold the thinking together with the visible label.

```python
params = MessageCreateParamsNonStreaming(
    model="claude-haiku-5-5",
    max_tokens=1024,
    output_config={"effort": "low"},
    messages=[{
        "role": "user",
        "content": f"Classify as positive/negative/neutral (one word): {text}"
    }]
)
```